**Quick one: the Zoom endpoint "Get a webinar SIP URI with passcode" is named "Get", so which read scope does it need?**

It doesn't use a read scope. Despite the word "Get" in its name, the Zoom plugin's granular OAuth scopes reference, part of Anthropic's knowledge-work-plugins repository, lists it under the `write` action. The two scopes shown are `webinar:write:sip_dialing` and `webinar:write:sip_dialing:admin`. No `:master` variant appears for this endpoint, whereas most Zoom webinar endpoints in the same table list one. If you were guessing the scope from the endpoint title, `webinar:write:sip_dialing` is the string to use instead.